To count how often subagents' tool calls get refused in a Claude Managed Agents (beta) multiagent session, reading the primary thread is not enough. The denied call's event and the error tool result that goes with it are found only on the thread stream of the subagent that made the call. The reason is that calls denied by the server under the `auto` tool permission are not cross-posted to the primary thread, unlike calls that pause for the client's approval.